**Does the key name inside my token Secret matter?**

*I made a Kubernetes Secret with a key called `token` for our Claude Enterprise MCP tunnel and referenced it in the Helm values. The new pod now shows `CreateContainerConfigError`.*

The key name matters, and `token` is the wrong one. The Helm value `tunnel.connectTokenSecret` has to name a Secret that contains a key called `connect-token`.

Whenever a new pod has the `CreateContainerConfigError` status, verify both parts: that the value in `values.yaml` points at the intended Secret, and that this Secret has the `connect-token` key. Fix it right away, because a stalled rollout leaves you on old pods that serve only until they restart.